**Connected server, missing tools**

Some MCP clients attach tools only at the moment a chat is created, so a server can show as connected while none of its tools are visible; opening a new chat is the remedy. A failed authorization calls for signing in with the right TestDino account, and absent project access calls for reconnecting with a correctly scoped token. This advice comes from the Troubleshooting list in the README for TestDino Plugins.